A support engineer needs Claude Code to find one error in a long server log, but she does not want the log's contents riding along for the rest of her session.

A subagent fits this job. It gets its own context window, with its own system prompt, the tools and her `CLAUDE.md`, but not her conversation. It runs its own turns, only its answer comes back, and everything else is thrown away. She can ask directly: "go through this log in a subagent".

Lydia Hallie's article "Maximizing the value of your Claude Code sessions" names the trade-offs. A subagent sometimes re-reads things the main session already had, and it pays for its own turns, so for a small job it is just overhead. It pays off when a job produces lots of output not worth keeping. The main session gets back only what the subagent chose to report.